**Quick check: does the directory an agent sees under `/mnt/memory/` come from the memory store's name?**

Yes. In the documentation for the `anthropic_beta_memory_store` data source in the Anthropic Terraform provider, `name` is the store's human-readable name, a string of 1–255 characters, and the store's mount-path slug under `/mnt/memory/` is derived from it. The slug matters because a memory store, a named container for agent memories, is mounted as a directory the agent can read and write when you attach it to a session via `resources[]`. The data source returns `name` as a read-only attribute, alongside the store's `memstore_...` ID in `id`.